**I copied a bucket ID into my attach request and got `storage_not_attachable`. Did I break anything, and where do I read the cause?**

Probably nothing changed. A failed Admin API attach for Enterprise Frontier Safeguards (EFS, in beta) reports its cause in `error.details.error_code`. A request failing with one of the documented codes changes nothing unless its `message` lists saved changes.

`storage_not_attachable` means that your Google Cloud Storage bucket isn't activated, or that `external_storage_id` doesn't name External Storage (Anthropic's record of a bucket) in your organization. Activate the bucket or correct the ID, then resend. If the `message` gives a different reason, contact your Anthropic account team.

A related code, `storage_profile_mismatch`, means the bucket and workspace must have the same user profile, or both have none. Follow its `message`.